**Q: Claude's response gives me a tool name as a string. What's a tidy way to get from that to my Python function?**

A dictionary works. The Claude Cookbook tutorial on Programmatic Tool Calling (November 24, 2025) maps each tool name to its Python implementation:

```python
from utils.team_expense_api import get_custom_budget, get_expenses, get_team_members

tool_functions = {
    "get_team_members": get_team_members,
    "get_expenses": get_expenses,
    "get_custom_budget": get_custom_budget,
}
```

The three functions come from the tutorial's mock expense API, and the keys match the `name` values in the tool definitions sent to the Claude Messages API. In its traditional tool calling loop, the application reads the name and input from each tool use block in the response and runs the matching function:

```python
tool_name = block.name
tool_input = block.input
result = tool_functions[tool_name](**tool_input)
```